# Why Claude Desktop v4.29.0 opened Unified Claude after November 10, 2026

On devices running Claude Desktop v4.29.0 (2026-10-27), the next launch from 12:00 PM PT on November 10, 2026, measured by the device's clock, opened Unified Claude when one managed key had no value. Where Cowork was on, the missing value counted as `standard`, which leaves `chatTabEnabled` and `chatAdvancedFileAnalysisEnabled` without effect. Releases before v4.29.0 did not change. The current view also stayed in Cowork-on deployments that set `chatSessionRetentionDays` but not a matching number of days in `coworkSessionRetentionDays`; from v4.16336.0 (2026-11-03), setting `chatSessionRetentionDays` no longer prevented `standard`. The key behind this behavior is `desktopHome`.